**`pdf`, `xlsx` and other always-synced skills**

`pdf` and `xlsx` are examples of Anthropic skills that always sync to Claude Code, meaning they download from claude.ai whenever a session syncs the account's skills. Only some of Anthropic's skills work this way. Every other skill follows its toggle: turning it on or off in the skills settings on claude.ai changes whether Claude Code syncs it.